Creating a store, seeing which files it holds, and retiring it each map to one raw HTTP request in Claude Managed Agents memory stores (public beta, header `agent-memory-2026-07-22`). Listing the memories is `GET /v1/memory_stores/{memory_store_id}/memories`. Archiving, which cannot be undone and blocks new memory writes, is `POST /v1/memory_stores/{memory_store_id}/archive`. Creation is a `POST` to the base path that the others extend, `/v1/memory_stores`. Leave the `managed-agents-2026-04-01` header off these requests, because carrying both beta headers results in a 400.